Guests at a hotel mostly ask the concierge bot about breakfast hours, yet every request carries definitions for spa bookings, valet, laundry and browser automation. The developer built a keyword filter that guesses which tools to send, and it often guesses wrong.

On the Claude API, `defer_loading: true` excludes a tool from the initial system prompt. The tool loads on demand when the tool search tool, such as `tool_search_tool_bm25_20251119`, returns a `tool_reference` for it.

Placement depends on the tool. The custom spa and valet tools take the property on their own definitions. On `browser_toolset_20260801` and `computer_toolset_20260801` it is set per member inside `configs`, never on the entry, with the same value for every enabled member. For `mcp_toolset`, it is handled through the MCP toolset configuration. The wait tool doesn't accept it, and a deferred tool can't also carry `cache_control`.